"Refuse what you don't understand" was the rule at a car rental company, so its Claude review service returned HTTP 422 for any event kind it had no handler for.

That rule backfires with Inference hooks, a feature of Claude Enterprise organizations only. A frame with an unfamiliar top-level `type` still needs a verdict, and an error status is not one. It is a webhook failure, and sustained failures trip the circuit breaker, which stops enforcement. The AI security server's default branch should answer HTTP 200 with an allow:

```json
{
  "action": "allow"
}
```

This default has one consequence to plan for. If the server has no rules for the file frame yet, files fall into that branch and every one is allowed. The developer must ship file handling before an Owner turns on **Check files**.